# Checklist: test a Claude Code status line script before and after enabling it

Claude Code's status line sends JSON session data to a script on stdin and shows what the script prints. That contract can be reproduced in a terminal, so most faults can be found before the script goes into settings.

**Before configuring**

- [ ] The file is executable. Run `chmod +x ~/.claude/statusline.sh`.
- [ ] It produces output when run manually. Simulate the session data with mock JSON:

```bash
echo '{"model":{"display_name":"Opus"},"workspace":{"current_dir":"/home/user/project"},"context_window":{"used_percentage":25},"session_id":"test-session-abc"}' | ./statusline.sh
```

- [ ] The output goes to stdout rather than stderr.

The mock payload supplies a model display name, a workspace directory, a context percentage of 25 and a session ID. A script that reads those fields should print them back.

**After configuring, if the bar is blank**

- [ ] The folder is trusted. An untrusted folder leaves the status line empty, and so does a script that fails.
- [ ] The debug log has been read. Start Claude Code with `claude --debug`. The script's stderr is logged each time the status line is invoked, whereas the exit code is logged only for the session's first invocation.
- [ ] Claude has tried the command. Ask it to read your settings file and execute the `statusLine` command directly, so that errors come to the surface.

**If you would rather not build one**

Pre-built configurations exist in two community projects, ccstatusline and starship-claude, which come with themes and additional features.